Turning a capability on with a tool definition is far less work than operating a sandbox. For letting Claude call tools from code, one option works that way: you run no infrastructure, execution is safe and secure by default, and both the environment and its instructions have been optimized for Claude. That option is Anthropic-managed execution of programmatic tool calling. Supported models include Claude Sonnet 5.6 on the Claude API, and the code execution tool must be version `code_execution_20260120` or later.